A language-tutoring app shows a student's conversation with an agent correctly, but every new message that the backend posts is denied. The backend's IAM role holds only `GetSession`, which authorizes reads.

Claude Platform on AWS controls access through AWS IAM actions, and writes inside a Claude Managed Agents session belong to `UpdateSession`. That single action authorizes:

```text
POST   /v1/sessions/{id}/events
POST   /v1/sessions/{id}/resources
POST   /v1/sessions/{id}/resources/{id}
DELETE /v1/sessions/{id}/resources/{id}
POST   /v1/sessions/{id}/threads/{id}/archive
```

Adding `aws-external-anthropic:UpdateSession` to the role lets the backend send events to the session. The same grant also permits adding, changing or removing the session's resources and archiving one of its threads, so the developer should expect those abilities to arrive together. CloudTrail classifies each of these calls as a Data event.